How many tokens did one agent session consume, and what did it cost? Operators hosting the Claude Agent SDK have reason to ask, since tokens, not containers, typically make up most of the bill: a single long session can reach dollars, against roughly $0.05 an hour for a minimal container. The Agent SDK capability that accounts for tokens and cost session by session is called cost tracking.